Version suffixes differ by family among the Claude 5-series models that Claude Managed Agents (beta) accepts. Fable and Mythos use `-1` and `-2`: `claude-fable-5`, `claude-fable-5-1`, `claude-fable-5-2`, `claude-mythos-5`, `claude-mythos-5-1` and `claude-mythos-5-2`. Opus and Sonnet use `-5` and `-6`: `claude-opus-5`, `claude-opus-5-5`, `claude-opus-5-6`, `claude-sonnet-5`, `claude-sonnet-5-5` and `claude-sonnet-5-6`. The only 5-series Haiku entry is `claude-haiku-5-5`. One more supported model, `claude-mythos-preview`, has no version number in its ID.